The letter "A" on a year in an earnings update stands for actual, and "E" stands for estimate; getting that notation right is one of five items to confirm before delivery. The other four are a ticker symbol free of typos, a company name free of typos, dates that are accurate and current, and correct quarter and year references. These items appear under "Factual Accuracy" in the best-practices reference of the earnings-analysis skill, part of the earnings-reviewer plugin in anthropics/financial-services, Anthropic's GitHub repository.